**Is it safe to print `event.Delta.Text` on every runner event?**

*Looking at a teammate's Go code for the Claude API's streaming tool runner, I see `fmt.Print(event.Delta.Text)` with no filter. Won't events that aren't text put junk on the screen?*

They won't. For events from the Go SDK's beta streaming tool runner, `event.Delta.Text` is empty unless the event is a text delta (an incremental piece of text). Printing an empty string with `fmt.Print` writes nothing, so only text reaches the terminal and your teammate's line is correct:

```go
for events, err := range runner.AllStreaming(ctx) {
    if err != nil { log.Fatal(err) }
    for event, err := range events {
        if err != nil { log.Fatal(err) }
        fmt.Print(event.Delta.Text) // empty unless the event is a text delta
    }
}
```

The `runner` is created by `client.Beta.Messages.NewToolRunnerStreaming`.